**My JWT library accepted the Sign in with Claude ID token. Am I done?**

*It decoded with no exception, so I figure the library checked everything.*

It may not have. Most JWT libraries verify the signature and `exp`, but many look at `iss` and `aud` only if you supply the values you expect, so supply them. The `nonce` comparison is your job.

In the Sign in with Claude beta, refuse the ID token (the Anthropic-signed JWT describing your user) unless all four conditions hold:

* `iss`, the issuer, equals `https://identity.anthropic.com/users`.
* `aud` equals your app's client ID.
* `exp` is still in the future.
* `nonce` equals the random value your back end generated and stored with the browser session when it sent the user to `auth.claude.com`.

One failed condition is enough to reject the token.